Consider a deployment job that authenticates with a service account key and has to update an organization webhook endpoint on the Claude API (beta). Updating, like creating, deleting, or replacing a signing secret, requires the account's organization role to be `admin`. A job that only lists or gets endpoints works with either `developer` or `admin`. Personal keys follow the same split, and so do `org:admin` tokens, unless they're scoped to a workspace other than the organization's default one and so can't manage endpoints.